How individual content pieces are doing is measured by pageviews and unique visitors, time on page, bounce rate, social shares, conversions credited to the content, and which pieces rank at the top and bottom. Organic search results are measured differently, through organic sessions, keyword ranking movement, the number of pages indexed, backlinks acquired and the best-performing pages. Anthropic's Marketing plugin assigns these to the content performance and SEO/organic channel reports of its `performance-report` skill.